Kata and gVisor do the same job in a Kubernetes deployment of self-hosted Claude Managed Agents. Each is a sandboxed runtime, meaning that it separates the commands run by agents from the kernel of the node. The standard container runtime, `runc`, offers no such separation. A sandbox started under `runc` is an ordinary container, so the agent's commands share the node's kernel. Anthropic recommends using gVisor or Kata.